An automation engineer, Felix, runs Claude Code through the SDK with dozens of MCP tools connected, and his jobs edit many files. Tool rounds feel slow, memory climbs and transcripts fill the disk. He checks whether an update would help.

According to its changelog, Claude Code 2.1.208 targeted each of these:

- **CPU:** it cut per-tool-call CPU overhead in print/SDK sessions with many MCP tools by caching tool-pool assembly, for up to 7x faster tool rounds at high tool counts.
- **Memory:** it bounded the file edit read cache to 16 MB instead of pinning up to 1,000 full files.
- **Disk:** it reduced session transcript size by up to 79x in edit-heavy sessions and bounded checkpoint disk usage by pruning superseded file-history backups.

The 7x and 79x figures are upper bounds tied to those conditions. Felix updates to 2.1.208 or later.